**Splitting participants into groups in a Zoom Video SDK app**

A developer who wants small-group rooms in an app built on the Zoom Video SDK has to build them, because that SDK offers no native breakout rooms. So says the breakout-rooms reference in the Zoom plugin for Claude, found in anthropics/knowledge-work-plugins. The app sets up separate Video SDK sessions, its code transfers participants from one session to another, and the logic for managing rooms is written by the developer. The name the reference gives to this alternative is "Subsessions".